A developer of a quiz-grading tool sent one stop signal to each conversation after reviving the grading agent. Seconds later, one of them answered a teacher's old question and began calling tools.

This follows from how `user.interrupt` works on a self-hosted Claude Managed Agents server. The event closes open tool calls, but the agent can then respond to an earlier message and call tools. A single interrupt isn't proof that the session stopped, so an administrator loops: interrupt, wait a few seconds, read the status, and list events with `order` set to `desc`.

The loop ends when either condition is true:

- The session is `idle`, and no `session.thread_status_running` event is newer than the last interrupt.
- The session is `idle`, and its newest `session.status_idle` event has a `stop_reason.type` of `budget_reached`.